Four requests land on the backlog of a spreadsheet-cleanup agent. Casual users want to know which step is running. Analysts want to see why rows were merged. Someone wants a label on screen while Claude thinks. Power users want a formula handed over, character for character, before the job ends.

Claude Platform has a separate option for each:

- **Step-by-step status with reasoning hidden:** progress updates, the short notes between tool calls. On the Messages API, with a supported model such as `claude-fable-5-2`, set `thinking.display` to `"updates"` and send the `thinking-display-updates-2026-08-18` beta, since the setting is in beta.
- **Reasoning on screen too:** show a summary of the thinking.
- **A status line while Claude thinks:** use thinking titles.
- **Exact text partway through, such as code or that formula:** give Claude a custom tool that sends a message.